**Q: Can an agent in Claude Managed Agents use spreadsheet or slide skills, and can it direct other agents?**

A: Both are set on the agent definition. The `skills` array accepts Anthropic skills, with a `skill_id` of `xlsx`, `docx`, `pptx` or `pdf`, and custom skills, which take their own `skill_id` and a `version` such as `"latest"`. The `multiagent` field makes the agent a coordinator and lists the other agents by id. The API reference in Anthropic's launch-your-agent skill shows the two fields as follows:

```json
"skills": [{"type": "anthropic", "skill_id": "xlsx"},
           {"type": "custom", "skill_id": "skill_abc123", "version": "latest"}]
"multiagent": {"type": "coordinator", "agents": [{"type": "agent", "id": "agent_..."}]}
```